A legal team checking which terms govern a company's use of EFS with Claude should look at the company's own agreement with Anthropic. That agreement can include the Commercial Terms of Service, the Service Specific Terms, and the Internal use only terms. The team should also note the release stage, because the offering is a beta. EFS is short for Enterprise Frontier Safeguards, the program made available under those terms.